**What are the rules for changing which tools Claude has once a conversation is underway?**

With preserved thinking on the Claude API, treat `tools` as append-only, and declare the full set at the start where you can. Appending a regular tool or deleting one causes the `tool_set_changed` prefix break.

- **Adding late:** append the tool with `defer_loading: true`, which is safe only while the tool is unreferenced, and announce it with a `tool_addition` in an appended `role: "system"` message.
- **Withdrawing:** send a `tool_removal` block and leave the definition in the array. If Claude still calls the tool, return an ordinary "not available" error.

Both blocks depend on mid-conversation system messages, which some models, Claude Sonnet 5 for example, do not accept.